**Picking the program field for a customer status screen**

A developer building a screen that shows each customer's Enterprise Frontier Safeguards (EFS) approval on Claude Platform has to bind it to the right user profile field. Enterprise Data Controls has no place on that screen: it's a program that platforms can't offer to their customers, so the field reporting it, `programs.edc`, doesn't apply. The screen's data, meaning the `pending`, `active`, or `rejected` status and the per-feature values, comes from `programs.efs`, which the C# and Go SDKs call `Programs.Efs`.